**Our retry code still sends `fallback-credit-2026-06-01`, and I just noticed a July-dated header exists. The June one is dead now, right?**

It isn't. `fallback-credit-2026-06-01` remains a listed alternative to `fallback-credit-2026-07-01`, and that holds on all platforms that support fallback credit: the Claude API, Claude Platform on AWS, Microsoft Foundry, Amazon Bedrock, Amazon Bedrock (bedrock-runtime), and both the Anthropic managed and Google managed offerings of Claude Models on Google Cloud.

Either value meets the beta header requirement for fallback credit, the Messages API feature that reduces what you pay when a refused request is retried on a different Claude model. For new code, the standard instruction names the later header, `fallback-credit-2026-07-01`, sent with the first request and with the retry. The feature is in beta on select models.